A grant-proposal writer has two model names in its config: one for the model that drafts the text, and one for a second model that the drafter consults. The developer bumped the first from `claude-fable-5` to `claude-fable-5-2`, left Claude Opus 5.5 as the second, and now gets a 400 error.

This setup uses the advisor tool, which is in beta. The drafting model is the executor, and the model it consults is the advisor. A Claude Fable 5 executor accepts advisors such as Claude Fable 5 and Claude Opus 5.5. A Claude Fable 5.2 executor rejects both with a 400 error and accepts only Claude Fable 5.2 or Claude Mythos 5.2.

The fix is to set the advisor's `model` to `claude-fable-5-2` or `claude-mythos-5-2` in the same change as the executor's. Claude Mythos 5.2 is available only to organizations verified through Anthropic's verification programs.